**Q: Calling a model from a Claude Code mod. Can I stream the output, get JSON back, or turn on thinking?**

All three arrived in Claude Code 2.1.333 (November 30, 2026), split across two calls.

`$.model.stream` was added so a mod can read a model completion piece by piece as it is written. That suits showing text while it is still being produced.

`$.model.complete` gained two options: `schema`, for JSON replies, and `thinking`, for extended thinking. Its results also began naming the model that answered, so a mod can see which model produced the reply it received. Note that `schema` and `thinking` were added to `$.model.complete` specifically.